# grow-pipeline With and Without Connectors

The `grow-pipeline` skill in Anthropic's Small Business plugin researches the market, builds a prospect list, writes outreach and logs each touch. Connectors, the links to an owner's outside tools, determine how far each of those jobs goes.

| Job | Connected | Not connected |
|---|---|---|
| Prospects | Apollo (or Clay) plus HubSpot is the full path | Web research plus an uploaded customer CSV produce a ranked list |
| Outreach | Gmail or Microsoft 365 adds sending | Draft-only, formatted to paste anywhere and sent by hand |
| Record | Activity goes to the CRM against the right contact and deal | The log lives in a lightweight spreadsheet |
| Calls | Zoom adds recorded discovery and sales calls to the log | No recordings are added |

Of the path with no connectors at all, the skill says, "That is a real run."

Review of the copy does not depend on a mail connector. The owner reads message one in full, skims the shape of the rest, and edits. Each correction goes back into the voice profile, the shared record of how the owner writes, so that it does not have to be repeated.

Logging belongs to Step 4, where the `crm-autopilot` skill runs in log mode. It takes every touch that was sent or drafted, noting who, when, and where it falls in the sequence. Each open row receives a next step with a date, and quiet prospects are surfaced for the next pass. The spreadsheet fallback exists so that a later run knows who was already contacted and nobody receives the same opener twice.

Zoom comes with limits. Access is read-only and reaches only meetings that the owner hosted or attended. Its recordings list returns a one-month window per call, so a sweep asks month by month.